**Does the order of calls matter when I hand a task to a Managed Agents session that uses dynamic workflows? My Python draft posts the task and connects to the event stream afterward.**

Reverse those two steps. In Managed Agents (beta), a client that follows workflow runs, the multi-piece jobs an agent can start with dynamic workflows, opens the stream first and sends the `user.message` from inside it:

```python
with client.beta.sessions.events.stream(session.id) as stream:
    client.beta.sessions.events.send(
        session.id,
        events=[{"type": "user.message", "content": [{"type": "text", "text": task}]}],
    )
    for event in stream:
        print(event.type)
```

`task` holds the text of your request, wrapped in a `text` content block. The SDK adds the `managed-agents-2026-04-01` beta header to these `client.beta.sessions` calls for you.